**Q: Checking before I apply: for a telemetry destination in the Anthropic Terraform provider, I leave `/v1/traces` off the URL but can keep our gateway's `/otlp` prefix. Correct?**

A: Yes on both points. The `endpoint_url` of an `anthropic_telemetry_destination` may include a path prefix such as `/otlp`. The per-signal path `/v1/traces` should not be included, because the API appends it on delivery.

```terraform
endpoint_url = "https://gateway.example.com/otlp"
```

One case needs an extra setting. If your collector takes traces on another path, also set `traces.endpoint_url`, which is part of the resource's optional `traces` argument.